An ID recorded for a project or finding in the earlier version of Claude Security is not the ID that the item has after moving. Two kinds of objects are affected, projects and findings, according to Anthropic's changelog entry "Earlier Claude Security version retires," dated November 23, 2026. Once moved to the latest version of Claude Security, each has a new ID in the API.